Three conditions govern the switch to the retention mode `none` on Amazon Bedrock's `bedrock-runtime` endpoint when you offer zero data retention (ZDR) to end customers. The account must have ZDR. The change is made region by region, for every AWS region in use. An account or project that serves Claude Fable keeps its mode, because `none` can block that model, and the next move there is to contact your Anthropic account team. Ask that team first as well if Enterprise Frontier Safeguards is set up. After checking your models and noting the current mode, run this AWS CLI command:

```bash
aws bedrock put-account-data-retention --mode none --region us-east-1
```